Checking delivery status on 50 purchase orders takes several steps in different systems. The status comes from a supplier portal after logging in, it gets compared with SAP, and discrepancies are identified and contract terms checked. A choice between escalating and auto-correcting follows, then follow-up emails and a logged outcome. All of this might happen in one session, within a single agent run, for the Claude-based operations agents built by Duvo, according to Anthropic's case study.